After a merger, one engineer owns both a PHP dental-appointment reminder app and a Ruby invoicing app. Each will draft messages with Claude Opus 4.6 on Amazon Bedrock's `bedrock-runtime` endpoint, and she has to choose dependency lines for both.

Version bounds matter here. Claude models numbered 4.6 or lower don't support API version `2026-10-21` on Bedrock, the latest Anthropic SDK sends it by default, and such requests can return a 400 error. Both apps should install the last major SDK version before that default, along with an AWS package.

The PHP app uses Composer and holds the Anthropic SDK below 1.0:

```bash
composer require "anthropic-ai/sdk:<1.0" aws/aws-sdk-php
```

The Ruby app adds two lines to its Gemfile:

```ruby
gem "anthropic", "~> 1.0"
gem "aws-sdk-bedrockruntime"
```

The bounds differ between the languages, so the PHP constraint can't be copied over to Ruby.